**Is there one standard procedure for getting a just-released Claude model working on self-hosted Claude Managed Agents, or does it vary?**

It varies with `inference.provider`, the setting that decides where your server sends model calls. For a model that is newer than your server's release:

- With `anthropic` (the Claude API) or `bedrock` (Amazon Bedrock), there is usually nothing to do, because the server finds the model in the provider's model list.
- With `vertex` (Claude Models on Google Cloud) or `foundry` (Microsoft Foundry), add the model to `model_id_overrides`.
- With `gateway` (a model gateway that you run), add the model to `model_map`.

Whenever you change a setting for this, restart your servers afterward.